A paralegal ends each shift scrolling through chat to assemble an update, after a day of hunting for old answers. He wants to know how much time an assistant has saved elsewhere.

The Claude Tag guide for startups (November 13, 2026) reports figures from Moritz, an AI-native law firm where everyone from the CEO to paralegals asks Claude first in Slack. Questions that took up to 30 minutes of searching get answered in under two. The end-of-shift update, now drafted from the day's threads, went from about an hour of assembly to a five-minute edit.

Stefan Mandaric, co-founder and CTO, explained: "A firm working across 44 countries generates hundreds of one-off questions a month that no one will ever build a feature for. Claude Tag answers them from our own history in Slack. Every answer is a thread with links, so institutional memory compounds."